**Q: Hi, I'm pretty new to APIs and I just want to try looking up a teammate in our organization from my terminal. Could someone give me a command I can paste?**

Use curl against the Claude API's Get User endpoint, a beta organization endpoint that retrieves one organization member by user ID. Set two shell variables first: `USER_ID` for your teammate's user ID and `ANTHROPIC_API_KEY` for your API key. Then run:

```bash
curl https://api.anthropic.com/v1/organizations/users/$USER_ID \
    -H 'anthropic-version: 2026-10-21' \
    -H "Authorization: Bearer $ANTHROPIC_API_KEY"
```

Each `-H` adds a request header. The first sets the optional `anthropic-version` header, and the second sends your key as a bearer token. Keep the double quotes on the second one so the shell substitutes your key.